Filters come first and plain-words search is the fallback: when a user describes the Singapore home they want, the request is mapped onto ANJU's search filters, and plain words are reserved for cases those filters can't express. The user is also shown how ANJU, the property site at anjuspace.com, interpreted what was asked. This approach is what the ANJU Singapore Property Search plugin teaches Claude.